Usage credits purchased for paid Claude plans are generally non-refundable, and that holds even when the user cancels the subscription or deletes the account. Exceptions exist where local law gives a refund right for unused credits and in cases of fraud. An eligible user asks for the refund the same way as for a plan: log in, open the support messenger through "Help" and "Get help," click "Send us a message" and "Accept," and choose "Claude Refund Request."